Having spent a week on agent commands, an intern at a wine-pairing app now types `beta:` in front of everything out of habit. Today he only needs to see which models are available and send one test prompt.

In the Anthropic CLI (`ant`), that prefix is for beta resources: agents, sessions, environments, deployments, vaults and memory stores. Models and messages are addressed without it:

```sh
ant models list
ant messages create --model claude-opus-5-6 --max-tokens 1024 \
  --message '{role: user, content: "Hello"}'
```

The first command lists models. The second sends a single user message to `claude-opus-5-6` with `--max-tokens` set to 1024. The value of `--message` is relaxed YAML with unquoted keys, and strict JSON is accepted too. Repeating `--message` appends another element to the conversation.